The default workspace ID of a Claude Platform organization is a `wrkspc_` identifier that shows up in two useful places. API responses for that workspace carry it in the `anthropic-workspace-id` response header, and a Developer API key scoped to the default workspace carries it in the key's `scope` field. Both Get Workspace and Update Workspace accept the ID. Update Workspace, however, rejects a new name for the default workspace.